**Images and text returned from a page both count**

Consider an agent that inspects a product listing by reading its accessibility tree, grabbing a screenshot, zooming in on a price and pulling the console entries. The screenshot and the `zoom` image are charged as image input, while the tree and console entries add tokens as text tool results. Page text and network entries are counted the same way as other text. All of this falls under standard tool use pricing, which is how Anthropic bills the browser use tool, `browser_toolset_20260801`.